An intern named Lucas copies a workflow step from an old branch. It has the right permission flag, but it names a model from an earlier generation, and he wonders whether that matters for the safety settings.

It does, according to the `CLAUDE.md` of the GitHub repository anthropics/claude-agent-sdk-typescript. Steps that run the Claude Code action pass `--permission-mode auto`, under which a tool call that needs permission and is not covered by the allowed tools runs only if Claude Code's safety review passes it. The file says to use `claude-opus-4-6` or a newer model with it. On a model older than `claude-opus-4-6`, Claude Code falls back to its default permission mode, so the flag alone does not give the step auto mode. Lucas changes the step to `claude-opus-4-6` or something newer.